**What format should screenshots be in when I return them to the computer use tool?**

Encode them as base64 PNG or JPEG. When Claude calls the `screenshot` member of the `computer_toolset_20260801` toolset, your application answers with a `tool_result` whose content holds an image block. This Python snippet shows the PNG form, where `png_base64` is your encoded capture:

```python
content = [
    {
        "type": "image",
        "source": {
            "type": "base64",
            "media_type": "image/png",
            "data": png_base64,
        },
    }
]
```

Large screenshots are worth compressing, because doing so can improve performance. Alongside the image, include relevant metadata, such as a timestamp or the state of the display. The image must also fit your model's size limits before you send it, since the Claude API won't downscale it.